Section 11, References, is the last of the sections (8-11) that Step 4 of the clinical trial protocol skill generates. In Anthropic's `anthropics/life-sciences` GitHub repository, the file `04-protocol-operations.md` instructs Claude to produce 30-60 references for it, taking up 60-150 lines. The references are to be organized by category, and they are to be built from the research data that Step 1 of the skill gathered earlier in the workflow.